**Prompt Review: Comparing SaaS Peers in Claude**

A junior analyst with the S&P Global integration enabled drafted this prompt for Claude:

```
Tell me which SaaS company is best and make slides.
```

**Reviewer's comments**

The draft names no provider, peer group, metrics or period. Claude's competitive analysis workflow, which compares companies in any sector with comparable metrics to find the most attractive investment, works in steps. Start with a baseline (S&P Global data may need its own subscription or API key):

```
Using S&P Global, retrieve market cap, P/E ratios, revenue growth, and EBITDA margins for these 3 SaaS companies: CRM, NOW, and DOCU for the last fiscal year.
```

A snapshot cannot tell sustainable growth from temporary momentum, so add trend data:

```
Also get their quarterly revenue for the last 8 quarters to analyze growth consistency.
```

The draft also skips the Analyze phase, in which Claude interprets retrieved data through calculations, comparisons and pattern recognition to find trends, compute metrics and produce insights. Spell out the work, including the PEG ratio (P/E relative to growth):

```
Rank these companies by revenue growth and margin expansion. Calculate the PEG ratio for each. Identify which companies are gaining market share based on relative growth rates. Flag any companies with declining margins.
```

Finally, replace "make slides" with an outline. Ask for a 6-slide PowerPoint presentation containing a title slide, a market overview, a comparative metrics table, growth trajectory charts, a valuation comparison with P/E and PEG ratios, and an investment recommendation slide.